Update RBAC Group Default Claude Code Managed Settings is the POST endpoint for the default Claude Code managed settings in Anthropic's beta organization API:

```
POST /v1/organizations/claude_code/managed_settings/rbac_group_default
```

It can set the default settings, replace them, or clear them with `null`. The defaults it changes are the ones that members belonging to no RBAC Group in `rbac_group_order` receive in `rbac_groups` mode.